Searching organization event logs for the wording of a prompt or a model reply turns up nothing, since the Compliance API's Activity Feed captures resource events such as chat creation and file uploads. For traffic from Claude Console or from the Claude API with API-key authentication, other Compliance API endpoints do not supply that text either. The only message content available for those workloads is a flagged message, returned by the Safety Cases API.